`"content": []` on a `web_search_tool_result` block is how the Claude API's web search tool reports a search that completed and matched nothing. The block looks like this:

```json
{
  "type": "web_search_tool_result",
  "tool_use_id": "srvtoolu_01WYG3ziw53XMcoyKL4XcZmE",
  "content": []
}
```

No error has occurred here and there is no `error_code` to read. A real failure replaces the list with one error object of type `web_search_tool_result_error`.